**Prosper Global's pilot midline survey**

Prosper Global's pilot midline survey gathered results from the humanitarian organization's Claude pilot, covering 42 users across 13 teams. As reported in the Claude customer story on Prosper Global, 98% of those users reported faster workflows. The average time reduction across tracked tasks was 88%. In a single month, more than 540 hours were saved across 29 tracked tasks.